"Claude subscription" and "Anthropic Console" name two different ways of authenticating Claude Code. The Claude subscription option means that you sign in with a claude.ai account on the Pro, Max, Ultra, Team, or Enterprise plan. The Anthropic Console option covers two cases: authenticating with an Anthropic API key, or signing in to a Console account without one. The distinction matters because the authentication method determines which Claude Code features are reachable.